App Attest is one of two ways to ship an app built on Claude for Foundation Models, the beta Swift package that connects Claude to Apple's Foundation Models framework; the other is a proxy on your own back end. App Attest has a limit during development: it doesn't work in the Simulator. To develop without it, get a Developer API key scoped to one workspace from the Claude Console at `https://platform.claude.com/`.